**What goes into each skill that `/plugin-dev:create-plugin` writes, and how long is it supposed to be?**

In Phase 5 of this plugin-dev command for Claude Code, Claude first asks for concrete usage examples, or reuses those from the Phase 3 design questions. It plans the supporting resources in `scripts/`, `references/` and `examples/`, then creates `skills/<skill-name>/`. The SKILL.md it writes has a third-person description with specific trigger phrases, a lean body of 1,500-2,000 words in imperative form, and references to the supporting files. After that, the skill-reviewer agent validates each skill.